**Which Safari checkbox matters when debugging the Claude Office add-in**

Finding the Claude Office add-in from Safari on a Mac requires the browser's developer features to be showing. The checkbox to tick is labeled *Show features for web developers*, and it sits on the Advanced page of Safari's Settings. Ticking it enables the Develop menu, where the add-in's host can be picked for inspection. Anthropic's `claude-for-msft-365-install` plugin, in its debug command, numbers this step gate 2 of the three needed for Safari Web Inspector.